To save effort, a developer at a genealogy site proposes moving her letter-transcription cleanup from individual Claude calls to batch prediction on Google Cloud's Agent Platform. She also wants to try a different Claude model. She expects encrypted copies of the prompts and responses to keep landing in the project's bucket as before.

Those copies come from Enterprise Frontier Safeguards (EFS), a beta feature that holds covered prompts and responses in the project's Cloud Storage buckets, and both changes touch its limits. EFS doesn't cover batch prediction, so work moved there leaves its coverage. Beyond that, EFS covers only the endpoints and models listed in the setup guide that the Anthropic account team provides.

Before switching, she checks the new model and the endpoint against that guide. If the cleanup job has to remain under EFS, it stays on a listed endpoint and model, outside batch prediction.